**Q: What details do I actually get back about each Workspace when I list them through Anthropic's Terraform provider?**

The `anthropic_beta_workspaces` data source returns one entry per Workspace in `items`, and every attribute is read-only:

- `id` and `name` identify the Workspace.
- `created_at` and `archived_at` are RFC 3339 datetime strings. `archived_at` is `null` if the Workspace is not archived.
- `display_color` is the hex color code that represents the Workspace in the Anthropic Console.
- `tags` holds user-defined key-value pairs.
- `compartment_id` and `external_key_id` relate to encryption with a customer-managed key.
- `user_profile_id` names the attached user profile, if there is one.
- `data_residency` and `inference_data_privacy` are nested attributes.

```hcl
output "names" {
  value = data.anthropic_beta_workspaces.all.items[*].name
}
```